Anthropic's Research announcement of April 15, 2025, titled "Claude takes research to new places," included a statement about what would follow. The company said that in the coming weeks it would expand the range of content sources available to Claude and Claude's ability to do research in more depth. It described the launch as "just the beginning of updates to make Claude an even better collaborator."